When Claude Desktop on third-party (3P) logs are stored in an S3 bucket, verifying that a device sends prompts and tool inputs uses a temporary local copy. After the test prompt `Run this command: echo laptop1-capture-check` goes out, the files written since that moment are downloaded into a newly created empty folder, which is deleted once the search is finished. The search is the same `grep` command that the content capture check uses for folder storage, pointed at the download folder:

```bash
grep -rohE '(prompt|tool_input)"[^}]*laptop1-capture-check' \
  <download-folder> | sort -u
```